A wrong tax number with a confident label is the failure that Anthropic's Small Business plugin sets out to prevent, so no skill may run a US calculation on a non-US business and call it an estimate. Skills built for one country's rules look at the stored `Country` value first. If the business is somewhere else, they state the mismatch in a single line, explain what help remains available, and halt the country-specific math. This check is laid down in the plugin's currency and locale rule, `small-business/shared/currency-and-locale.md`.